**On-call runbook: end one running session in a self-hosted environment**

Scope: Claude Managed Agents (beta), self-hosted workers, Claude API credentials, Python SDK. On a cloud platform, other credentials replace the two keys named below.

**1. Work from your operations tooling, not the worker host.** Stop calls belong there. Leave the claim and keep-alive endpoints alone, since the worker helpers run that loop.

**2. Look up the work item ID.** Call the List Work Items endpoint and authenticate with the environment key:

```
Authorization: Bearer $ANTHROPIC_ENVIRONMENT_KEY
```

Your organization API key is rejected by that endpoint.

**3. Set the variables yourself.** Away from the worker host, nothing sets `ANTHROPIC_WORK_ID` for you. Assign it the ID from step 2, and have `ANTHROPIC_ENVIRONMENT_ID` set to the environment's ID.

**4. Send the stop with the organization API key.** The stop endpoint takes either key, but the organization key from outside the worker host is the one to use. Don't set `ANTHROPIC_API_KEY` on the worker host to save a step, because agent tool calls would then be exposed to an organization-scoped credential.

```python
import os

import anthropic

client = anthropic.Anthropic()

work = client.beta.environments.work.stop(
    os.environ["ANTHROPIC_WORK_ID"],
    environment_id=os.environ["ANTHROPIC_ENVIRONMENT_ID"],
)
print(work.state)
```

**5. Read the state.** A default stop puts the item in `stopping`. It becomes `stopped` after the worker has seen the request on its next lease heartbeat, canceled the session's in-flight tool calls and confirmed. With a Python SDK worker, synchronous `@beta_tool` calls can't be canceled, and the worker waits up to 150 seconds in total for them.